**What a Bedrock listing tells you about each memory store**

For every Claude memory store listed on Amazon Bedrock, the response reports an identifier (`id`), a human-readable label such as "User Preferences" (`name`), three timestamps (`created_at`, `updated_at` and `archived_at`), whether the requester made the store (`created_by_me`), and the store's ARN (`resource_arn`). A `type` field with the fixed value `"memory_store"` completes the item. These are the fields of each entry returned by the beta List Memory Stores (Amazon Bedrock) endpoint, `GET /anthropic/v1/memory_stores`.